To rank items, a horizontal bar chart is the first choice, and the alternatives are a dot plot or, for comparing two periods, a slope chart. Comparing categories calls for vertical bars, switching to horizontal bars when categories are many, or a lollipop chart. Change over time is best drawn as a line chart, with an area chart for cumulative or compositional data. These pairings of data relationship and chart come from the data-visualization skill in the Data Analyst plugin of Anthropic's anthropics/knowledge-work-plugins repository.